**Runs still paused after raising the budget**

A developer might raise the budget on a Claude Managed Agents session (beta) and find that its workflow runs, the background executions of agent-written programs, stay paused. Two conditions explain this. The first is that an interrupt paused the runs as well, in which case neither raising nor removing the budget resumes them. The second is that the session has used a model without a list price, and then the budget must be removed. Outside those cases, runs paused by the budget resume on either change, a raise or a removal of the session's budget.